**Procurement wants us to buy Claude through a cloud vendor instead of directly. Does that cost us the memory tool?**

It doesn't. The memory tool, Claude's client-side way of keeping files between sessions, reaches well beyond the first-party Claude API. Through the Messages API, and for all models, it is also available on:

* Amazon Bedrock
* Amazon Bedrock (bedrock-runtime)
* Claude Platform on AWS
* Claude Models on Google Cloud (Anthropic managed)
* Claude Models on Google Cloud (Google managed)
* Microsoft Foundry

The feature is marked stable on each of these platforms, as it is on the Claude API. Your application still stores the memory files in its own infrastructure.